Port 8400 is where the self-hosted Claude Managed Agents server accepts requests on Kubernetes, using plain HTTP. Your applications send the server API key with those requests. Place a load balancer or ingress that terminates TLS in front of the `cma-server` Service before the first client outside the cluster connects. Afterward, test it from a machine outside the cluster, with your own host in the URL:

```bash
curl -s https://<host>/cma-server/healthz
```

Expect `{"status":"ok"}` in reply.